**Conflict and strength queries in the internal-investigation skill**

The internal-investigation skill in Anthropic's claude-for-legal employment-legal plugin defines two queries for weighing evidence. A conflict query ("where do accounts conflict") surfaces all `contradicts_entry` links, the log field that points to a conflicting entry. For each one it states the conflict, the entries in tension, and what documentary evidence, if any, bears on it. A strength query ("what's the strongest evidence on each issue") presents, issue by issue, the highest-significance entries, any documentary corroboration, and any unresolved conflicts.